To review what a user did with Claude in Chrome or Claude for Microsoft 365, a compliance team needs the transcript of a session that took place on that user's machine. Capture happens while the user is signed in with a Claude Enterprise account. The same holds for Claude Code, Claude Science, and the Claude add-ins for Google Slides, Google Docs, and Google Sheets. All of these transcripts are retrieved through the local session endpoints of the Compliance API.